Seth Hain, SVP of R&D at Epic, said at Anthropic's "The Briefing: Enterprise Agents" that there is "an immediate opportunity for agentic AI to help every patient, clinician, and health system operator." He named three examples: patients getting medical questions answered in Epic's MyChart, insights for clinicians at the point of care drawn from the exam room conversation, and more automation in the back office. Hain placed all of them on the same integrated platform.